Two colleagues compare their Claude Code logs of finished helper agents. Noor's log has many rows with no agent name, while Felix's has none, although they work in similar sessions.

Their `SubagentStop` matchers explain it. That hook also fires for Claude Code's internal agents, such as those behind prompt suggestions, and `agent_type` is an empty string for them when the session runs without an agent name of its own. Noor's matcher is `"*"`. A hook runs for empty-type events when its matcher is omitted, `""`, `"*"`, or a regular expression that matches an empty string. Felix names an agent type, and such a matcher doesn't match an empty `agent_type`:

```json
{
  "hooks": {
    "SubagentStop": [
      {
        "matcher": "Explore",
        "hooks": [
          {
            "type": "command",
            "command": "/path/to/log-agent.sh"
          }
        ]
      }
    ]
  }
}
```

Noor can name the types she wants, or keep `"*"` if she wants the internal agents logged as well.